Data handling for Claude Managed Agents (beta) covers `/v1/agents`, `/v1/sessions` and `/v1/environments`:

| Item | Status |
| --- | --- |
| HIPAA | Not eligible, for all Managed Agents sub-features |
| Zero data retention (ZDR) | Not eligible, except self-hosted Managed Agents under Legacy ZDR |

Sessions are stateful resources. A session's transcript remains until you delete it.